**No audio in Docker with the Zoom Meeting SDK**

An app built on the Zoom Meeting SDK for Linux may have no audio inside a Docker container. The troubleshooting advice in the Zoom plugin's reference is to write a two-line config file, and to do so before the app is launched. The setting `system.audio.type=default` sits under `[General]`, as below, and the file is saved as `~/.config/zoomus.conf`.

```
[General]
system.audio.type=default
```